A tennis club has hired a freelancer for one day to let Claude query its court-booking tools on a private server. The club's manager asks what to have ready so the day isn't lost to setup.

The freelancer plans to follow the quickstart for MCP tunnels, a Claude Platform research preview (access is by request) that connects Claude to a private MCP server. His checklist has three items:

- A role in the Claude Console that is allowed to manage MCP tunnels.
- Docker and Docker Compose on a machine with outbound internet access.
- OpenSSL 1.1.1 or later, used to generate the certificates.

The third item depends on which computer he gets. macOS and most Linux distributions come with OpenSSL preinstalled. On Windows it has to be installed separately, and the `openssl` binary must be on the `PATH`.